**Q: When I change a prompt, I want a score that tells me whether it improved. Does the Claude Academy course on Bedrock show how to grade results, or do I have to read every response myself?**

Grading is part of the curriculum. "Claude with Amazon Bedrock" teaches you to build evaluation frameworks for prompts, and it uses two grading approaches. In model-based grading a model does the scoring, and in code-based grading a program does it. The course teaches both approaches. Evaluation frameworks are also a named focus of its 6-lesson "Prompt engineering" module, next to prompting strategies and systematic testing approaches.